**How to build an issue filter in the Linear GraphQL API**

These steps follow the API reference of the linear-api skill, part of the Linear plugin in anthropics/claude-tag-plugins.

1. **Wrap each field in a comparator.** The form is `{ field: { op: value } }`. The operators `eq`, `neq`, `in`, `nin` and `null` apply to every field type. Numbers and dates take `lt`, `lte`, `gt` and `gte`. Strings take `contains`, `notContains`, `containsIgnoreCase`, `startsWith` and `endsWith`.
2. **Nest to reach a related object.** Matching on a team's key is written `{ team: { key: { eq: "ENG" } } }`, and matching on an assignee's email is written `{ assignee: { email: { eq: "a@b.c" } } }`.
3. **Use a collection filter for has-many relations.** Labels are such a relation, and they accept `some`, `every` and `length`, as in `{ labels: { some: { name: { eq: "bug" } } } }`.
4. **Combine conditions.** Top-level fields in one filter object are implicitly AND'd. Explicit boolean logic uses `{ and: [ {...}, {...} ] }` or `{ or: [ {...}, {...} ] }`.
5. **Pass the result to a list field.** All list fields are connections, meaning paged lists that accept `filter`, `orderBy` and `first`/`after` (or `last`/`before`).

```graphql
issues(
  first: 50
  orderBy: updatedAt
  filter: {
    team: { key: { eq: "ENG" } }
    assignee: { null: true }
    state: { type: { nin: ["completed","canceled"] } }
    labels: { some: { name: { eq: "bug" } } }
  }
) { nodes { identifier title } pageInfo { hasNextPage endCursor } }
```

The four conditions must all hold, so this query returns unassigned ENG issues labeled "bug" that are neither completed nor canceled. For further pages, pass `pageInfo.endCursor` as `after`. The page size `first` can go as high as 250, and `orderBy` can be `createdAt` instead of `updatedAt`.